Ben's architecture notes live outside the repository, partly in tools he has connected to Claude and partly in old chat messages. While Claude drafts a description of his system's risks, it asks what else it may read, and he is inclined to allow everything.

The command he ran is `/claude-security:threat-model`, from the Claude Security plugin for Claude Code. It reads the code and any scan report, then asks whether it may also read folders, connectors, or pasted text. Two warnings apply to his answer.

First, if Ben lets Claude read his connectors, its search terms leave his machine, and those terms can include words from the scan report. Second, Claude can be misled by what it reads in connectors, or by text that he pastes. An outdated chat message is one example. He should therefore check the draft before saving, as a wrong statement can hide a vulnerability from a later scan.